`InvokeModel` and `Converse` are the two APIs through which Amazon Bedrock's `bedrock-runtime` endpoint serves Claude models, and that endpoint uses AWS event-stream encoding. Bedrock has a second endpoint for Claude, `bedrock-mantle`, which belongs to the offering named Claude in Amazon Bedrock. It works differently on both counts: requests go to the Messages API at `/anthropic/v1/messages`, and streaming uses SSE (server-sent events).